**What kind of environment do Agent Skills run in? I'm wondering whether it's more than a text store.**

It's a code execution environment. Each Agent Skill exists as a directory on a virtual machine where Claude has filesystem access, bash commands and code execution. In the Skills architecture, that agent virtual machine offers Bash, Python and Node.js, and its file system holds the Skill directories, for example:

```text
skills/bigquery/
skills/docx/
skills/nda-review/
skills/pdf/
```

Each contains a `SKILL.md`. Some hold more: `skills/pdf/` also has `forms.md`, `reference.md` and `extract_fields.py`. Claude works with these directories through ordinary bash commands. On the Messages API, you list each Skill's `type` and `skill_id` in `container.skills` and include the code execution tool, whose container the Skills run in.